The `reconciliation` skill in Anthropic's finance plugin (GitHub repository anthropics/knowledge-work-plugins) gives four steps for reconciling the general ledger (GL) to a subledger. First, pull the GL balance for the control account as of period end. Second, pull the subledger trial balance or detail report as of the same date. Third, compare the totals, which should match if posting is real-time. Fourth, investigate any differences, such as timing of posting, manual entries not reflected, or interface errors.